**Are the beta and non-beta token counters interchangeable for structured outputs?** I'm new to the `anthropic` Python SDK and assumed the beta one does everything the regular one does.

They differ on `output_format`. In 1.x, the non-beta `messages.count_tokens()` still accepts it when the value is a type, such as a Pydantic model class, and raises `TypeError` for a dict. `beta.messages.count_tokens()` has no `output_format` parameter at all in 1.x. It only ever took the dict form, and that form was removed.

```python
# non-beta: a type is accepted
client.messages.count_tokens(..., output_format=Order)

# beta: the schema goes in output_config
client.beta.messages.count_tokens(
    ...,
    output_config={"format": {"type": "json_schema", "schema": Order.model_json_schema()}},
)
```

In both calls, `Order` is your Pydantic model.